The ux-copy skill of Anthropic's Design plugin adapts tone to context and names four cases. Success messages are celebratory but not over the top. Error messages are empathetic and helpful. Warnings are clear and actionable. Neutral messages are informative and concise. The guidance sits under the skill's Voice and Tone heading.